An on-call engineer at an online grocery sees checkout errors climb around noon. She wants the logs and numbers from that window, plus anything that shipped nearby, without gathering each piece by hand.

The `/debug` skill of the Engineering plugin in Anthropic's knowledge-work-plugins repository handles this if a monitoring tool is connected. The skill refers to that tool by the placeholder `~~monitoring`. When the connection exists, the skill tells Claude to:

- Pull logs, error rates and metrics from around the time of the issue.
- Show recent deploys and config changes that may correlate.

The wording is "may correlate", so a deploy shown near noon is a suspect and not yet a proven cause. Without a monitoring connection, the plugin's commands still work standalone, and she can supply logs and recent changes herself when she runs `/debug`.